Claude Desktop can be opened with a link, and so can the Claude mobile app. Both are interfaces for accessing Anthropic's Claude: Claude Desktop is the desktop app, while the mobile interfaces are named Claude for iOS and Claude for Android. Opening by link is therefore available on the desktop side and on the mobile side, not on just one of them.